To show visitors a friendly notice when caption generation fails, a museum exhibit app keeps a lookup table of regular expressions, such as `/rate/i` and `/key/i`, and tests each one against the text of whatever the Claude call throws.

That table should go. In the Claude API TypeScript SDK (`@anthropic-ai/sdk`), failures arrive as typed exception classes, and the rule is to identify them with `instanceof` and never by matching strings in the error message. The class itself says what kind of failure occurred, so the message is left for logging.

```typescript
import Anthropic from "@anthropic-ai/sdk";

const client = new Anthropic();

try {
  await client.messages.create({
    model: "claude-opus-5-6",
    max_tokens: 16000,
    messages: [{ role: "user", content: "Write a caption for a bronze sundial." }],
  });
} catch (error) {
  if (error instanceof Anthropic.RateLimitError) {
    console.error("Rate limited - retry later");
  } else if (error instanceof Anthropic.APIError) {
    console.error(`API error ${error.status}:`, error.message);
  }
}
```

The specific class comes first, and the general `Anthropic.APIError` comes last.